**Is there a way to say which version of my agent a session should use? Right now I pass only the ID (PHP, Claude Managed Agents).**

There is. Agents are reusable, versioned objects, and the PHP SDK lets a session refer to one by its bare ID or through the typed class `BetaManagedAgentsAgentParams`, which names the version as well:

```php
// By ID
$session = $client->beta->sessions->create(
    agent: $agent->id,
    environmentID: $environment->id,
);

// By ID and version
$session = $client->beta->sessions->create(
    agent: BetaManagedAgentsAgentParams::with(id: $agent->id, version: $agent->version),
    environmentID: $environment->id,
);
```

Both forms require an agent that was created beforehand with `$client->beta->agents->create()`. The `::with()` call as written assumes PHP SDK 1.0.0 or later; earlier versions need a `type:` argument on most `::with()` calls.